**Q: I remember that re-adding the same folder in the Claude Desktop import wizard duplicated every session. Is that still true?**

That's the behavior on Claude Desktop versions before 3.1623.0, where the wizard copies every session again. From 3.1623.0 on, the import wizard in Claude Desktop on third-party (3P) skips the sessions it marks as already imported and copies the rest.

You can still see repeats in two cases. A session that changed after you imported it is copied again as a separate session. A project can also arrive a second time with a number after its name, such as **Northwind (1)**.